**Review exercises: recognizing a good workload for the advisor tool**

These exercises cover the Claude Platform advisor tool, a beta feature (header `advisor-tool-2026-03-01`). With it, a faster and lower-cost executor model asks a higher-intelligence advisor model for a plan or course correction mid-generation, then continues the task.

**Exercise 1.** A computer use agent fills in forms over many steps. Nearly every step is mechanical, but a poor initial plan wastes the whole run. Is this a fit?

*Answer.* Yes. Long-horizon agentic workloads of this shape, including coding agents and multistep research pipelines, are what the pattern suits. Quality lands near what the advisor model would achieve alone, while most tokens are generated at the executor's rates.

**Exercise 2.** A help widget answers one question per session and then closes.

*Answer.* This is a weaker fit, because single-turn Q&A leaves the advisor nothing to plan.

**Exercise 3.** A chat product shows a dropdown of models and forwards messages to whichever one the user selects.

*Answer.* This is also a weaker fit. In a pure pass-through model picker, users have already chosen their own balance of cost and quality.

**Exercise 4.** In an analysis workflow, each turn truly demands the stronger model's full capability.

*Answer.* The advisor is a weaker fit here as well. The pattern is meant for work where most turns are mechanical, and this workflow has none of those.

**Exercise 5.** A team upgrades its executor to a model almost as capable as its advisor. What happens to the advisor's benefit?

*Answer.* It shrinks, since the gain gets smaller as the executor's capability approaches the advisor's. Results vary by task, so the team should re-evaluate on its own workload.